**Timeline: a guest's path to checkout in Claude Commerce Agents**

This sequence follows an illustrative shopper through the shopping agent from Anthropic's anthropics/commerce-agents repository. The host is the business's application, the backend connects to its systems, and the executor returns tool results to the model.

**1. Arrival.** The shopper has not signed in. The host still treats them as a principal and marks the session as a guest. In the repository's example hosts, a demo profile id supplied at session start stands in for real sign-in.

**2. A request that needs an account.** The shopper asks for saved addresses. The backend raises an exception, and the executor subclass turns it into "ask the customer to sign in". Order history would trigger the same path.

**3. Sign-in.** Once the guest signs in, the host starts a new session.

**4. A step out of order.** The shopper tries to submit something that depends on an eligibility check which has not run. The backend, which tracks the flow's state by session, raises its own exception class. Through `domain_error`, the executor subclass produces a tool result naming the missing step, so the call does not read as a system failure and the model can explain what comes first.

**5. Checkout.** The `checkout` tool renders the cart, which concludes the agent's role, since nothing in the repository places an order or takes payment. If checkout is a route in the business's own app, the card links to it with no extra implementation. With a platform's hosted checkout, `checkout_handoff` supplies the URL for the cart. In a marketplace where sellers check out separately, it supplies one entry per seller.